**Is a workspace-level role enough to register end customers?**

Holding a role only at workspace level is enough for a service account but not for a human. To register end customers on the Claude API with `POST /v1/user_profiles`, or to manage those records afterward, a service account can be a developer or admin of either the workspace or the organization. An engineer using a personal credential has to be a developer, admin, owner or primary owner in the organization itself. These are the role rules for managing user profiles.